The Batch API is a Claude API cost lever that defers non-interactive workloads to an asynchronous queue. It is step six of the Claude Cookbook cost checklist. In the Cookbook's cost optimization notebook, whose prices are a snapshot from August 9, 2026, the Python helper `usage_cost(usage, model=MODEL, batch=False)` prices a batch request at 0.5 times the standard cost, using this final line, where `cost` is the standard dollar amount:

```python
return cost * (0.5 if batch else 1.0)
```